Resumable Messages on Claude Platform on AWS reach four model families, and Claude Mythos isn't one of them. The Messages API beta, which continues a paused assistant turn with a resumption token, is listed there for eleven models: Claude Fable 5.2, Claude Fable 5.1, Claude Fable 5, Claude Opus 5.6, Claude Opus 5.5, Claude Opus 5, Claude Opus 4.8, Claude Sonnet 5.6, Claude Sonnet 5.5, Claude Sonnet 5 and Claude Haiku 5.5.